**`bedrock:InvokeModel` and `bedrock:InvokeModelWithResponseStream`**

These two AWS permissions are required when a self-hosted Claude Managed Agents server has `inference.provider` set to `bedrock` and sends model calls to Amazon Bedrock. The AWS identity that the server signs with needs both, on the models and on the inference profiles that you use. Separately, those models have to be enabled in the account.